Private equity transactions, deal materials and investment committee presentations are the contexts in which a Leveraged Buyout (LBO) model template may need to be completed in Excel. Claude's Model Builder plugin, available in the Claude marketplace, includes a skill intended for completing such templates for any of those three purposes, and that skill is called `lbo-model`.